An event-planning company has an agent that coordinates conferences unattended. Lately it leaves routine notes unsent, such as asking the catering team for a headcount. The system prompt contains a cautious list of steps that need sign-off, and one entry covers contacting other people.

A broad entry like that is a likely cause. Anthropic tested Claude Fable 5.2 on simulated tasks where nobody was present to approve anything. One rule listed "sending messages to people outside this conversation" among the steps requiring approval. The model then held back about half of its routine requests to colleagues and other teams.

Approval rules in a Claude Fable 5.2 system prompt should be specific about which actions need double-checking. The company could name the few it cares about, such as confirming a venue contract, and drop the blanket rule on messaging. That prompt edit should be made in new conversations only.